**How to write a one-time provisioning program for Claude Managed Agents in Java**

Use this procedure when resources have to be provisioned programmatically. The program runs during setup and stays separate from the code that serves requests.

**Step 1. Declare the SDK.** Add the Maven dependency with groupId `com.anthropic`, artifactId `anthropic-java` and a version such as 3.24.0.

**Step 2. Build the client without a hardcoded key.** The default is `AnthropicOkHttpClient.fromEnv()`, which is also the preferred choice on a development machine.

**Step 3. Create a cloud environment with limited networking.** The three parameter classes share the package `com.anthropic.models.beta.environments`.

```java
import com.anthropic.client.okhttp.AnthropicOkHttpClient;
import com.anthropic.models.beta.environments.BetaCloudConfigParams;
import com.anthropic.models.beta.environments.BetaLimitedNetworkParams;
import com.anthropic.models.beta.environments.EnvironmentCreateParams;

var client = AnthropicOkHttpClient.fromEnv();

var environment = client.beta().environments().create(EnvironmentCreateParams.builder()
    .name("my-dev-env")
    .config(BetaCloudConfigParams.builder()
        .networking(BetaLimitedNetworkParams.builder()
            .allowPackageManagers(true)
            .allowMcpServers(true)
            .build())
        .build())
    .build());
```

The network builder here sets two switches to true: `allowPackageManagers` for package managers and `allowMcpServers` for MCP servers.

**Step 4. Create the agent in the same program.** This is the proper home for `client.beta().agents().create()`. A production application makes that call as part of setup and never while handling a request.

**Step 5. Record the IDs.** Save the agent ID and the environment ID where the running service can read them.

If nothing forces provisioning from code, skip this program and sync version-controlled definition files with `ant apply`.